Six versions is the largest count for any family among the current recommended Claude models, and it belongs to Claude Opus (5.6, 5.5, 5, 4.8, 4.7, 4.6). Four Active versions belong to Claude Sonnet (5.6, 5.5, 5, 4.6). Two families have three versions apiece, numbered 5.2, 5.1 and 5: Claude Fable and Claude Mythos, the latter restricted to verified organizations. The shortest list, with versions 5.5 and 4.5, is Claude Haiku. Together the five families total 18 Active models on the Claude API.